**Q: Say I use a nickname or acronym that was never recorded. What does the productivity plugin's memory-management skill tell Claude to do?**

The skill, from Anthropic's anthropics/knowledge-work-plugins repository, lays out a lookup flow that ends with asking you. First, Claude is told to check `CLAUDE.md`, the "hot cache" of frequently used people, terms and projects. If the term isn't there, the second step is to search `memory/glossary.md`, the full glossary. If it is still not found, the third step is to ask the user: "What does X mean? I'll remember it." In the skill's made-up example, "ask todd about the PSR for phoenix", all three terms are found at the first step, with Phoenix resolving to a DB migration project.